**Editing an environment's description from the shell**

Someone with an API key in `$ANTHROPIC_API_KEY` and an environment ID in `$ENVIRONMENT_ID` can change that environment's description with one request to `api.anthropic.com`:

```bash
curl https://api.anthropic.com/v1/environments/$ENVIRONMENT_ID -H 'Content-Type: application/json' -H 'anthropic-version: 2026-10-21' -H 'anthropic-beta: managed-agents-2026-04-01' -H "Authorization: Bearer $ANTHROPIC_API_KEY" -d '{"description": "Python environment with data-analysis packages."}'
```

The key goes in the `Authorization` header after `Bearer`, and the `anthropic-beta` header carries `managed-agents-2026-04-01`. The new text is the only field in the JSON body. This request is the Claude API's beta Update Environment method.